**Anatomy of a mouse call in the `computer` toolset (Claude Messages API)**

The Claude Messages API groups its mouse actions under a toolset named `computer`. Among the tools in that toolset are `left_click`, `left_mouse_down`, `left_mouse_up`, `middle_click`, `mouse_move` and `right_click`. A call to one of them is represented by a tool use block, and every tool has a block type of its own. A left click is a `ComputerLeftClickToolUseBlock`, for instance, and a right click is a `ComputerRightClickToolUseBlock`.

Although the type names differ, the blocks for these six tools share one layout:

- `type` is `"tool_use"`, which is also its default.
- `id` is a string that matches the pattern `^[a-zA-Z0-9_-]+$`, so it consists of letters, digits, underscores and hyphens.
- `caller` has the type `ToolUseCaller`.
- `input` is an object specific to the tool.
- `name` is the tool's name, such as `"middle_click"`.
- `toolset_name` is `"computer"`.

The `caller` field records which party invoked the tool call. That party is either the model directly or a server tool acting on the model's behalf.

Besides the block types, the API defines objects that hold config overrides for one tool at a time. `ComputerLeftMouseDownConfig` holds the overrides for `left_mouse_down`, and `ComputerLeftMouseUpConfig` holds those for `left_mouse_up`. The overrides for `middle_click`, `mouse_move` and `right_click` are in `ComputerMiddleClickConfig`, `ComputerMouseMoveConfig` and `ComputerRightClickConfig` respectively.